**`plugin_id`** is a string-or-null field in each `BetaAnalyticsSkillActivity` row from the Claude API's beta Get Skill Usage endpoint, `GET /v1/organizations/analytics/skills`. It holds the ID of the plugin that the skill came from, in the form that the Plugins API returns. The field is null when the originating plugin isn't known, and it is also null for Anthropic's plugins. The endpoint is available on a Claude Enterprise plan with an API key that has the `read:analytics` scope.